The C# SDK tool runner, a beta helper that loops over Claude API requests and executes tool calls, decides whether to keep going from each response's stop reason. Three values let it continue: `tool_use`, `pause_turn` and `compaction`. Any other stop reason ends the loop, and modifying the runner's state with `SetParams()` or `PushMessages()` does not prevent that exit. Change state only on turns whose stop reason is `tool_use`:

```csharp
await foreach (var message in runner)
{
    if (message.StopReason != "tool_use")
    {
        continue;
    }
    // State changes go here.
}
```